**Revising one part of an ip-legal practice profile**

A user who wants to revise only one part of their practice profile, the description of their IP practice kept by the claude-for-legal ip-legal plugin from Anthropic, has two routes. One is to open the config file, `~/.claude/plugins/config/claude-for-legal/ip-legal/CLAUDE.md`, and edit it by hand. The other is to be interviewed again on just that part, by passing its name after the `--redo` flag of the cold-start interview command:

```
/cold-start-interview --redo <section>
```